A developer building a Zoom integration has to pick app credentials, a grant type and scopes, decide how tokens get refreshed, and sometimes work out why Zoom OAuth is failing. Once work has been routed to an auth workflow, the Zoom plugin for Claude answers these questions with its authentication reference skill, named `zoom-oauth`. That skill is kept in the anthropics/knowledge-work-plugins repository on GitHub, at the path partner-built/zoom-plugin/skills/oauth/SKILL.md.